A financial institution that has experimented with AI and now wants production-scale deployments has to meet its own standards for compliance, security and performance. Claude.com hosts a guide addressed to institutions in that position. Its stated aim is to show how secure, scalable AI agents can be built on Claude, Anthropic's family of foundational models, with deployment running through the fully managed generative AI infrastructure of Amazon Bedrock. That document is titled "The Financial Services Guide to Building Autonomous AI Agents."